The ap-processor skill in Anthropic's Small Business plugin pulls a fixed set of fields from every bill. They are the vendor name as printed plus the matched vendor record in the ledger, the invoice number, the invoice date, the due date (or terms if only terms are printed), subtotal, tax, freight or delivery, total, and PO (purchase order) number. Line items are captured with description, quantity, unit price and extended amount. Remit-to details, which say where payment goes, are extracted when they differ from the vendor on file. The skill's rule for gaps is "Empty is a valid value; invented is not."